After patching everything from four rounds of automated security scans, a backend engineer runs a fifth round on code nobody has touched since the last scan. New bugs appear, and she wonders whether something is broken.

Anthropic's guide "Using LLMs to secure source code", published May 27, 2026 about working with Claude Opus, describes this as expected. The first run on a codebase typically has the highest number of findings. Later runs tend to have fewer vulnerabilities, though often more complex ones, because the simpler ones were patched in prior runs.

The guide warns against expecting the nth run to have zero new findings, for two reasons. Models are stochastic, meaning their output varies from run to run. A large codebase can also have a long tail of vulnerabilities that continue to trickle in even when the code is unchanged.